**Security review wants a list of every repo Claude can touch through one Bundle. Is the API response enough?**

*I planned to export the JSON from a Claude Tag Bundle and hand it over as the complete inventory.*

Label that export as partial. A Claude Tag Bundle, which gives Claude GitHub access wherever it's attached in Slack, returns two lists through the Claude Tag API (beta, Claude Enterprise organizations only): `repositories` for write access and `read_only_repositories` for read-only access. Those two lists aren't a full audit. A Bundle can hold access that neither list shows, such as access to a personal account's repositories. That remains true when both lists are empty, so empty arrays don't prove that the Bundle grants nothing.